For the wall display in her team's office, site reliability engineer Hana wants two panels about one environment: the individual jobs, and summary figures for the queue they sit in. She had planned to fetch every job and tally things herself.

The Anthropic TypeScript SDK has a method for each panel in the beta namespace `client.beta.environments.work`:

```ts
client.beta.environments.work.list(environmentID, { ...params });
// GET /v1/environments/{environment_id}/work
// -> BetaSelfHostedWorksPageCursor

client.beta.environments.work.stats(environmentID, { ...params });
// GET /v1/environments/{environment_id}/work/stats
// -> BetaSelfHostedWorkQueueStats
```

`list` supplies the first panel with a `BetaSelfHostedWorksPageCursor`, and `stats` supplies the second with `BetaSelfHostedWorkQueueStats`. Both are GET requests, and both take the environment ID as their first argument, with request parameters after it.